An accountant at a publishing house, Rashid, notices that the output tokens billed for some Claude replies seem high for the amount of text returned. He asks the developer which number to reconcile against and where the rest went.

In the Claude Messages API, the `MessageDeltaUsage` object answers both questions. `output_tokens` is the inclusive, authoritative total used for billing, so that is the figure Rashid reconciles. Next to it, `output_tokens_details` breaks output tokens down by category. It is a read-only decomposition meant for observability: it can show, for example, how many billed output tokens were spent on internal reasoning that may have been summarized before being returned.

The field holds an `OutputTokensDetails` object or null, so the developer's report handles the null case. Its numbers divide up the total and are not added on top of it.